# What a Heuristic Audit in Claude Cowork Produces

A heuristic audit rates interface screens against a fixed list of usability principles, called heuristics. Claude Academy teaches one as a design use case for Claude Cowork titled "Competitive teardown and heuristic audit." It takes about 10 minutes and yields a teardown of competitor flows in which the screens carry heuristic scores and the scores rest on evidence.

## Where the evidence lives

The evidence comes from a working folder, a single folder on the user's machine that holds four kinds of material:

- screenshots of competitor flows, such as `competitor-a-onboarding.png`
- PDFs from the competitors' help centers
- the team's own current screens
- the heuristic rubric, such as `heuristic-rubric.pdf`

The user grants Claude access to this folder in the Claude desktop app. Claude reads its inputs there and saves the scored teardown to the same place.

## Four properties of a useful teardown

**A named rubric.** The request tells Claude to use Nielsen's ten heuristics along with the team's three custom ones. A fixed list makes the scores comparable, which general impressions are not.

**A baseline.** Each finding is measured against the team's current product, so the teardown shows where a competitor is stronger and where it is weaker.

**A recommendation.** The request ends by asking for three patterns worth stealing and three to avoid. That closing request turns a report into a decision.

**Traceable scores.** The files in the folder act as the evidence, and every score points at a frame stored there.